**Troubleshooting: "Unknown tool" from your dispatcher in the Anthropic Java SDK**

*Symptom.* A tool class was registered with `addTool(...)` on the beta `MessageCreateParams` builder, and your dispatch method throws for a name you did not expect. A typical dispatcher, for a tool class `GetWeather` whose `execute()` method returns a `Weather` object, looks like this:

```java
private static Object callTool(BetaToolUseBlock toolUseBlock) {
    if (!"get_weather".equals(toolUseBlock.name())) {
        throw new IllegalArgumentException("Unknown tool: " + toolUseBlock.name());
    }

    GetWeather tool = toolUseBlock.input(GetWeather.class);
    return tool != null ? tool.execute() : new Weather("unknown");
}
```

It compares the name, turns the call's JSON parameters into an object with `input(Class<T>)`, and guards against null before executing.

*Likely cause.* The string being compared differs from the name that the SDK generated. `toolUseBlock.name()` returns the snake-case, all-lowercase form of the class's simple name, so comparing against `"GetWeather"` fails. Underscore placement depends on the neighbors of each capital letter:

| Position of the capital | Underscore | Class | Tool name |
|---|---|---|---|
| After a lowercase letter | Yes | `ParseJSON` | `parse_json` |
| After a capital, before a lowercase letter | Yes | `MyJSONParser` | `my_json_parser` |
| Anywhere else, such as after a digit | No | `S3Upload` | `s3upload` |

The last row is easy to miss: a check for `"s3_upload"` never matches the name derived from `S3Upload`.

*Fix.* Either change the comparison to the derived name, or put `@JsonTypeName` on the class to choose the name yourself. The SDK takes the annotation's value literally, with no case conversion, so the dispatcher can compare against that same string.